**Q: I'm following "Claude with Amazon Bedrock" on Claude Academy and assumed adding BM25 means learning a whole different interface from the vector store. Is that so?**

It doesn't. The course's Python `BM25Index` class, which implements BM25 (Best Match 25) keyword search, keeps an API similar to the course's vector store. You load content with `add_document()` and query it with `search()`:

```python
store = BM25Index()
for chunk in chunks:
    store.add_document({"content": chunk})
results = store.search("What happened with INC-2023-Q4-011?", 3)
```

Because the lexical system and the semantic system are consistent in this way, it is easy to use the two together in a RAG (retrieval-augmented generation) pipeline.